**Passing a stored secret to the Claude Code GitHub Action**

After a credential is saved as a GitHub secret, the workflow file hands it to the Claude Code GitHub Action through an input, and each credential type has its own. A subscription OAuth token, stored as `CLAUDE_CODE_OAUTH_TOKEN`, is passed like this:

```yaml
claude_code_oauth_token: ${{ secrets.CLAUDE_CODE_OAUTH_TOKEN }}
```

A Claude API key from the Claude Console, stored as `ANTHROPIC_API_KEY`, goes to the other input, `anthropic_api_key`.